`tunnel.tokenVersion` is the Helm value that you change to restart the pods of a Claude Enterprise MCP tunnel when a secrets tool writes the connect token. After a leak, keep the existing Kubernetes Secret, have the tool write the new token, and confirm that the Secret holds it. Then set `tunnel.tokenVersion` to any new value and apply the change. Never write the leaked token back.